A base SDK plus a Vertex add-on is the install pattern for both Go and Java on Claude Models on Google Cloud (Google managed). In Go, run `go get github.com/anthropics/anthropic-sdk-go/v2` and `go get github.com/anthropics/anthropic-sdk-go/v2/vertex`, then use `vertex.WithGoogleAuth()`. In Java with Maven, declare both artifacts:

```xml
<dependency>
    <groupId>com.anthropic</groupId>
    <artifactId>anthropic-java</artifactId>
    <version>3.27.0</version>
</dependency>
<dependency>
    <groupId>com.anthropic</groupId>
    <artifactId>anthropic-java-vertex</artifactId>
    <version>3.27.0</version>
</dependency>
```

Gradle takes the same coordinates in two `implementation(...)` lines. The Java class that provides the support is `VertexBackend`.